`budget_tokens`, used with `thinking.type` set to "enabled", belongs to extended thinking, the manual mode of earlier Claude models. That mode is deprecated on Claude Opus 4.6 and Claude Sonnet 4.6, and later models do not accept it. The latest models use adaptive thinking, where the model determines how much to think and effort steers that decision. Claude Fable 5.2, Claude Opus 5.6 and Claude Sonnet 5.6 have it always on. Claude Haiku 5.5 supports it too.